Outcomes, the Claude Managed Agents feature in which a separate grader checks an agent's results against a developer-defined rubric, came with a benchmark claim from Anthropic. In its May 12, 2026 recap of Code w/ Claude SF, the company reported that outcomes lifted task success by up to 10 points on the hardest problems. The measurement came from Anthropic's internal benchmarks.